A caller listing groups with the Claude API can adjust three things in the query string: the size of the result set, which group names are included, and which page of results is fetched. On List Compliance Groups (`GET /v1/compliance/groups`), those controls are `limit`, `name_prefix` and `page` respectively. None of them is required. This request sets two of the three:

```bash
curl "https://api.anthropic.com/v1/compliance/groups?limit=100&name_prefix=Engineering" \
    -H 'anthropic-version: 2026-10-21' \
    -H "Authorization: Bearer $ANTHROPIC_COMPLIANCE_API_KEY"
```